**The life of a message in the Zoom Team Chat API**

The Zoom plugin in the anthropics/knowledge-work-plugins repository includes a reference file, team-chat.md, that inventories the Zoom Team Chat API. Endpoints there are grouped by tag, and each has an operation ID. All paths sit under the base URL `https://api.zoom.us/v2`. The Chat Messages tag holds 15 operations, and many of them follow one message from creation to deletion.

A message begins at the collection path `/chat/users/{userId}/messages`. POST to that path sends a chat message, under the operation ID `sendaChatMessage`. GET on the same path, `getChatMessages`, lists the user's chat messages.

Adding `{messageId}` addresses one message. At `/chat/users/{userId}/messages/{messageId}`, GET retrieves it (`getChatMessage`), PUT updates it (`editMessage`), and DELETE removes it (`deleteChatMessage`).

Three further segments extend that single-message path:

```
PATCH /chat/users/{userId}/messages/{messageId}/emoji_reactions
PATCH /chat/users/{userId}/messages/{messageId}/status
GET   /chat/users/{userId}/messages/{messageId}/thread
```

The first reacts to the message (`reactMessage`). The second marks it read or unread (`markMessage`). The third retrieves a thread (`retrieveThread`).

Some operations in the tag do not start from a user. PATCH `/chat/channel/message/events`, with `channel` and `message` both singular, performs operations on a channel's message and is named `PerformMessageOfChannel`. A channel's pinned history messages are listed by GET `/chat/channels/{channelId}/pinned` (`listChannelPinnedMessages`). A forwarded message has its own identifier, `forwardId`, and is fetched with GET `/chat/forwarded_message/{forwardId}` (`getForwardedMessage`).